An architecture-software vendor likes how its rendering assistant, built on Claude Mythos 5.1, discusses materials with designers while a render is still going. A second deployment is planned, and the team is weighing Google Cloud against AWS.

That behavior comes from async tools in Claude Managed Agents, a beta feature that lets an agent keep responding while its tool calls run. The platform choice matters here. Claude Mythos 5.2, Claude Mythos 5.1, and Claude Mythos 5 support async tools on the Claude API and on Claude Models on Google Cloud (Anthropic managed). None of the three is among the supported models on Claude Platform on AWS.

To keep Claude Mythos 5.1 with async tools, the vendor chooses Google Cloud (Anthropic managed) or the Claude API. Going to AWS means switching to a model listed there, such as Claude Fable 5.1 or Claude Opus 5.6.